**What belongs in a coordinator's system prompt about delegation in Claude Managed Agents? Ours just says "use your team".**

That's too thin. In a multiagent session (beta), the coordinator receives delegation tools automatically and decides when to use them, so its `system` prompt should cover four things: what to hand off and to whom, how many subagents to run at once, what it keeps for itself, and what is too small to delegate. For example:

```python
system = (
    "Send each source to a Researcher, up to four at once. "
    "Send finished drafts to Fact checker. "
    "Keep the outline and the final summary for yourself. "
    "Do single lookups yourself; they are too small to delegate. "
    "For hundreds of sources, start a workflow run."
)
```

Pass that string as `system` to `client.beta.agents.create()` in the Python SDK. The last line says when to start a dynamic workflow run, which is meant for work with many pieces.